**I'm testing my error handling and want to send the Claude API a deliberately incomplete request from Java. But `build()` blows up with `IllegalStateException` first. Any way past that?**

That exception is the normal behavior of the Anthropic Java SDK: `build()` throws `IllegalStateException` when a required body parameter or property is left unset. To omit one on purpose, pass `JsonMissing.of()` to its builder method. `JsonMissing` marks the value as absent.

```java
import com.anthropic.core.JsonMissing;
import com.anthropic.models.messages.MessageCreateParams;
import com.anthropic.models.messages.Model;

MessageCreateParams params = MessageCreateParams.builder()
    .maxTokens(1024L)
    .model(Model.CLAUDE_OPUS_5_6)
    .messages(JsonMissing.of())
    .build();
```

Here `messages` is omitted, so `create()` gets an error from the API. The technique works for only some required parameters: omitting `model` or `maxTokens` makes `create()` and `createStreaming()` throw, and `createStreaming()` throws without `messages` too.